**True or false: five claims about the Claude Enterprise Spend Limits API**

The Spend Limits API serves Claude Enterprise organizations only. Among other things, it lets admins act on increase requests, which are members' requests for a higher spend limit.

**1. "Every pending request tells me what the member has spent."** False. A `pending` request usually has a live `spend_summary` holding the member's effective limit and period-to-date spend, but the field might be `null` when it could not be computed. For `approved` and `denied` requests it is `null`.

**2. "An `approved` request may never have been explicitly approved."** True. Explicit approval by an admin is one path. The status also appears when some other admin action raised the member's limit, or when Anthropic support raised a limit for the organization.

**3. "Denying a request locks the member out of asking again."** False. The member may submit a fresh request straight after a denial, since nothing but a `pending` request prevents a new one. An admin remains free to raise the limit directly at any time.

**4. "Approving and setting a limit directly are interchangeable."** False. Both `POST /v1/organizations/spend_limit_increase_requests/{id}/approve` and `POST /v1/organizations/spend_limits` write the same per-user row. Setting the limit directly, though, does not move a pending request to another status, so resolving one takes the approve endpoint.

**5. "A list filter with two values names the parameter twice."** True. List parameters use bracket notation, and the name followed by `[]` is repeated for each value:

```text
user_ids[]=user_01AbCdEfGh&user_ids[]=user_01JkLmNoPq
```